# Design note: per-session files and on-demand search in Claude Desktop on 3P

Claude Desktop on third-party (3P) treats a Chat conversation as a set of files on the device, using the same layout as tasks.

**The unit of storage.** One session state file under `local-agent-mode-sessions/` records the conversation. Its working directory contains the transcript, the session audit log, attached files in `uploads/`, and the files that Claude creates in `outputs/`, which serves as Claude's scratch space. In version 20.12914.0 or later, `uploads/` holds more than attachments: each long text that the user pastes into a message is copied there too, in tasks and in chats where Claude can run commands.

**Search without an index.** The app builds no index of conversation content, locally or server-side. A search by the user or by Claude reads through the per-session files on demand, and each conversation's files remain in their own directory.

**Separate directories don't mean sealed conversations.** In version 19.56994.0 or later, Claude in Chat can search and read the user's other chats and tasks on the device. It does so without asking first, and what it reads joins the current conversation, which goes to the inference provider. Either the user or an administrator can turn this access off.

**Removal.** Deleting a conversation's session state file together with its working directory removes the transcript, the audit log, everything in `uploads/`, and everything in `outputs/`. There is no content index to clean up afterward.